# Lecture notes: a feature belongs to a model, on a platform, at a time

Claude Platform features are not switched on for every model at once. Fast mode, an option that speeds up a model's output, shows this in three ways.

**It arrives per model.** On November 9, 2026, fast mode launched for Claude Fable 5.2 and Claude Mythos 5.2. Messages API requests could get output up to 2.5x faster, and the trade was premium pricing. "Up to" marks a ceiling.

**It can cover fewer platforms than the model.** The launch lists for Claude Fable 5.2 compared as follows:

| Platform | Model | Fast mode |
|---|---|---|
| Claude API | Listed | Listed |
| Claude Models on Google Cloud (Anthropic managed) | Listed | Listed |
| Claude Models on Google Cloud (Google managed) | Listed | Listed |
| Claude in Microsoft Foundry | Listed | Listed, as a separate deployment |
| Amazon Bedrock (`bedrock-runtime`) | Listed | Not listed |
| Claude Platform on AWS | Listed | Not listed |

Six platforms had the model and four had its fast mode.

**It can be withdrawn from a model.** Ten days earlier, on October 30, 2026, fast mode was deprecated for Claude Opus 4.8. Removal was scheduled for November 30, 2026, after which `claude-opus-4-8` requests with `speed: "fast"` would return an error. The named destination for teams that wanted to continue with fast mode was Claude Opus 5.5.

Dreams follows the same per-model pattern. It was in research preview with its own list of supported models, and Claude Fable 5.2 joined that list on November 9, 2026. The announcement named Claude Fable 5.2 only.